A technical writer has followed the steps to link her editor's assistant to the team chat, and the connection is not working as she expected. She wants to know where to take the problem.

The README for the Slack plugin, found under `partner-built/slack` in Anthropic's knowledge-work-plugins repository, names two places for questions about the Slack MCP server or for integration issues. The Slack MCP server is Slack's hosted server that the plugin connects Cursor IDE and Claude Code to.

The first place is the official Slack MCP server documentation at https://docs.slack.dev/ai/mcp-server/. The second is her workspace administrator. That administrator is also the person who must approve MCP integration before the feature can be used, so she can ask whether the approval has been given.